**Q: I want my Claude support agent to hand off to a human only when the customer asks. A narrow instruction like that can't hurt elsewhere, can it?**

That very edit backfired in an Anthropic test. During the first `hillclimb` search (a Claude API skill command) on tau2-bench retail on September 6, 2026, with Claude Sonnet 5 at `low` effort, a prompt edit said to transfer to a human only when asked. It fixed the 3 cases it targeted and broke 10 others with a generic "say what you can and can't do" template. The held-out pass rate came to 71.9%, under the search's 43-of-57 floor (75.4%), so the edit was rejected and reverted. Run your full evaluation set after such a change, since the targeted cases alone would have looked perfect.